**Timestamp fields of a Message Batch**

`created_at`, `expires_at`, `ended_at`, `cancel_initiated_at` and `archived_at` are the timestamp fields of the Message Batch object in the Claude API. Each holds an RFC 3339 datetime string:

```json
"created_at": "2024-08-20T18:37:24.100435Z"
```

`created_at` marks creation, and `expires_at` falls 24 hours after it. The other three can be null. `ended_at` is specified only once processing ends, `cancel_initiated_at` only if cancellation was initiated, and `archived_at` records when the batch was archived and its results became unavailable.